A non-lawyer who wants to log an IP maintenance filing or fee payment as made is first asked whether it was confirmed. Acceptable confirmation comes from the attorney or foreign associate who made the filing, or from USPTO TSDR, WIPO Madrid Monitor or the relevant registry. Claude learns the user's Role from the `## Who's using this` heading in the plugin's CLAUDE.md. This check is the consequential-action gate in Mode 4, `/ip-legal:portfolio --update`, of the ip-legal plugin's portfolio skill in Anthropic's claude-for-legal repository.